An engineering manager is about to roll out an AI coding assistant to a mixed group of developers, designers and analysts. He has to tell them how to approach it: hand over specifications and collect code, or something else?

Anthropic gave its own answer at the end of "How Anthropic teams use Claude Code", published July 24, 2025 after conversations with employees across the company. It concluded that Claude Code works best when teams focus on the human workflows that it can augment. The most successful teams treated it "as a thought partner rather than a code generator."

Anthropic named three habits of those teams. They explored possibilities, they prototyped rapidly, and they shared discoveries across technical and non-technical users. The stories behind the conclusion came from groups including Security Engineering, Product Design, Growth Marketing and Legal.